Three weeks of notes sit in a shared document after an engineer investigated why a real-estate listing assistant on Claude Haiku 5.5 kept losing its earlier reasoning, and nobody on the team can find the conclusion. The investigation was a preserved-thinking migration: on Claude Haiku 5.5, each `thinking` block's `signature` records the conversation before it, so editing earlier turns invalidates later reasoning. The report for such a migration has a set section order:

1. Scope, traffic classes, platform and model, enforcement status and quality bar
2. Baseline
3. Causes found
4. Changes
5. Causes measured and decided
6. Reasoning lost by routing
7. Production setting, CI replay and alert
8. Next step or approvals needed

The order and the required columns of the causes table stay fixed. The rest of the report can be adapted to the project.